**What is Orange trying to accomplish by speeding up manga translation with Claude?**

Rei Kuroda, VP of Studio Localization/Head of International Business at Orange, named two aims: reaching every reader and making sure creators are paid properly. In Kuroda's words from Anthropic's case study of the manga startup: "By developing a more efficient translation process, we aim to deliver all manga to everyone, creating a world where all can enjoy manga and ensuring creators receive proper returns for their work." The goal sits against a backdrop the case study describes, in which only 2% of Japanese manga gets officially translated.